An engineer at a logistics firm is writing a desktop tool for dispatch meetings and asks which events his code must react to while someone presents their screen. He has only thought about the beginning and the end.

In the Zoom Video SDK for Windows, changes to a screen share arrive through the `onUserShareStatusChanged` callback, and the Zoom plugin's screen share guide advises handling all four statuses. `ZoomVideoSDKShareStatus_Start` means a new share started, `ZoomVideoSDKShareStatus_Resume` means a paused share resumed, `ZoomVideoSDKShareStatus_Pause` means the share is temporarily paused, and `ZoomVideoSDKShareStatus_Stop` means it ended.

```cpp
switch (status) {
    case ZoomVideoSDKShareStatus_Start:   // New share started
    case ZoomVideoSDKShareStatus_Resume:  // Paused share resumed
    case ZoomVideoSDKShareStatus_Pause:   // Share temporarily paused
    case ZoomVideoSDKShareStatus_Stop:    // Share ended
}
```

He reads `status` with `pShareAction->getShareStatus()`, where `pShareAction` is the share object passed to the callback.